**On rollout day for a reseller client's `passthrough` user profile, some of their half-finished Claude chats seemed to lose earlier reasoning. Did we misconfigure something?**

Probably not, because this is an expected effect. A `passthrough` user profile is one whose `access_type` is `passthrough`, such as for a company that buys API access from you. Conversations already in progress went from no ID to that ID, which counts as a switch. After a switch to or from a `passthrough` ID, the Claude API can drop a conversation's earlier thinking blocks, as it does with thinking blocks from another account. The answer is then produced without that reasoning.

Send the ID anyway, and keep the same one on every later request in each conversation.